**Q: I keep looking for `AnthropicClient` under `Anthropic.Models.Messages`, since sending messages to Claude is all I want to do. Why isn't it there?**

Because the Anthropic C# SDK keeps the client in its root namespace. `AnthropicClient` and the top-level options belong to plain `Anthropic`, which you import like this:

```csharp
using Anthropic;
```

`Anthropic.Models.Messages` has a different job: it holds the non-beta request and response types, such as `MessageCreateParams` and `ContentBlock`. Code that sets up the client and also builds non-beta message requests imports both namespaces, the root one for `AnthropicClient` and its options and the `Models.Messages` one for the data types.